After an edit to the system prompt, the tools or an earlier message, a Claude Sonnet 5.6 request can ask the API to drop the thinking blocks that no longer pass its check. The request does so with `prefix_mismatch_behavior` set to `"drop_block"` and the `thinking-binding-controls-2026-08-01` beta header. To see which blocks were dropped, read the top level of the response. They are listed in the `input_transformations` array, which is `InputTransformations` in C# and Go and `inputTransformations` in Java and PHP.